ReliaQuest GreyMatter is a platform that integrates with the Claude Compliance API, the interface that security and compliance providers use to monitor Claude activity. The integration brings Claude Enterprise activity data into GreyMatter. Security and IT teams gain visibility into activity logs there, which they use to detect threats or unwanted behavior.